The same paragraph means different things depending on which Claude API resource it is written under. Beneath a deployment's frontmatter it opens every session. Beneath an agent's it is the `system` prompt, and beneath an environment's or memory store's it is the `description`. A vault offers no such slot, since `display_name` and an optional `metadata` are its only fields, so prose in a vault Markdown file gets the file refused. This mapping belongs to `ant apply`, which needs `ant` CLI 1.30.0 or later, and 1.34.0 or later for vaults.